An application that reaches Claude through Microsoft Foundry or Google Cloud can leave the agentic loop to Anthropic's SDK when it uses the Messages API. On Google Cloud, it makes no difference whether Claude Models on Google Cloud is the Anthropic managed or the Google managed offering. The beta feature that does this work, for all models, is the tool runner. Its Managed Agents support is listed for the Claude API and Claude Platform on AWS, but not for Foundry or for either Google Cloud offering.